**`oidc.scope_on_refresh: true`: cautions for the Claude apps gateway**

`scope_on_refresh: true` (Claude Code v2.1.260 or later on the gateway server) resends the sign-in scope list whenever the Claude apps gateway exchanges a refresh token. An identity provider that granted fewer scopes than requested can reject the refresh with `invalid_scope`. Existing sessions are exposed too if you add entries to `scopes` while the key is on. Unset it if refreshes start failing at `token_endpoint`. Where sign-in or policies depend on groups and the refresh-time id_token omits them, also enable `userinfo_fallback`.

```yaml
oidc:
  scope_on_refresh: true
  userinfo_fallback: true
```